Claude Sonnet 5.6 is available on Microsoft Foundry in both hosting options: Hosted on Anthropic and Hosted on Azure. That sets it apart from Claude Opus 5.6, which Foundry offers as Hosted on Anthropic only. The choice affects some server-side tools, since Hosted on Azure is limited to the basic `web_search_20250305` web search tool and the basic `web_fetch_20250910` web fetch tool.